"Which password does it want from me?" A developer prototyping a farmers-market stall allocator has added the hello test server to a new agent in the Claude Console, and the server's card shows **Needs vault**. He starts hunting through his files for a secret he never created.

No secret exists. He is following the quickstart for MCP tunnels on Claude Platform, a research-preview feature that lets Claude call a private MCP server. The sample server in that quickstart requires no authentication, so **Connect** or **Needs vault** on its card can be left alone.

With **Subdomain** set to `echo` and **Path** set to `mcp`, he moves on, selects an environment, and clicks **Create session**. The advice to ignore those prompts rests on this particular sample having no authentication, and it says nothing about a server of his own.